**`anthropic_workspace_member`: use, destroy, and exclusions**

`anthropic_workspace_member` gives a person access to a Claude workspace through the Anthropic Terraform provider. It fits people whose organization role is one such as user or developer, and `terraform destroy` takes the user back out of the workspace. Two groups are excluded. Organization admins and billing members hold a role in every workspace already, so the API refuses requests to add them to a workspace or to remove them from one.